**Three starting points for deciding who gets ZDR**

What Anthropic has told your company determines how you handle customer eligibility for zero data retention (ZDR) on certain Claude Platform models. Criteria approved in writing are applied customer by customer. Lacking that approval, you obtain the eligibility list that Anthropic provides. Being told that your customers apply straight to Anthropic takes you out of this check and into the process named "Let end customers apply for zero data retention."